# Timeline: one day in the life of a wrapping worker

This timeline follows a TypeScript `EnvironmentWorker` in a Claude Managed Agents (beta) self-hosted sandbox. The worker is the MCP client for an internal wiki server, whose tools are declared on the agent as custom tools: tools that the worker runs when the agent emits `agent.custom_tool_use`.

**08:00, startup.** The worker connects, lists the server's tools, converts them with `mcpTools()`, and registers them beside `betaAgentToolset20260401()`. This is the only listing it performs.

**10:15, a failed lookup.** The server reports a tool error for a missing page. The worker posts an error tool result, which gives the model something to react to.

**11:40, an attachment.** A call returns a resource link. That content type, like an audio block, has no tool result equivalent, so it surfaces as an error too.

**13:00, a server release.** The wiki team ships a new tool named `read`. Nothing changes for the agent. The worker's list dates from 08:00, and it has no means of adding tools to a running session.

**14:30, a naming problem.** `read` is also a built-in agent tool, and a custom tool's name cannot match one (`bash` is another example). The team settles on `wiki_read`, used both in the declaration and in the tool that the worker registers.

**15:00, step one.** The tools are declared again. The team does this on the agent. A session can also receive the change through an agent configuration update, provided that session is idle.

**15:10, step two.** The worker is restarted, lists the server's tools afresh, and can now serve the new one.